**Q: I work with HF for spreadsheet calculations in TypeScript. When is the `hyperformula` skill in Handsontable Skills intended to apply?**

According to its description, the `hyperformula` skill is for when the user works with HyperFormula, abbreviated HF. HyperFormula is a headless, open-source TypeScript spreadsheet calculation engine. One of the listed cases for using the skill is simply that the user mentions HyperFormula or HF, so either the full name or the abbreviation counts. The skill ships in the Handsontable Skills plugin on the Claude marketplace, alongside a second skill, `handsontable`, which is meant for questions about the Handsontable DataGrid JavaScript data grid.